**Visualizations for staff and volunteers in Claude**

Staff and volunteers form the internal audience for program data visualizations that Claude builds for a nonprofit. They respond to program performance and participant feedback, so those are the subjects to emphasize in a dashboard or presentation made for them. The priorities differ from those of board members, who want financial health and risk indicators. Naming staff and volunteers as the primary audience before the visuals are finalized lets Claude put performance results and feedback from participants in front.